To get validated data from incoming capital calls, capital account statements, distribution notices and valuations directly into operational systems, a fund administrator needs each document classified, its fields extracted and the results checked. At Alter Domus, the rules for extraction and validation are set per document type in a definition called a Blueprint, and checks happen while the document is being processed. Anthropic's case study describes the system that does this work as Alter Domus's Claude-powered document processing engine.